**Timeline: bunq and its assistant Finn**

bunq is Europe's second-largest neobank, built for people and businesses with an international lifestyle. The dates and figures below come from Anthropic's customer story about the bank, which describes how bunq uses Claude.

**2012.** Ali Niknam founds bunq. The customer story puts the bank at 20 million users across Europe, who spend, save, budget and invest through a single app.

**2023.** bunq launches Finn, a conversational assistant that helps users search their finances and find their way around the app. The bank then builds a multi-agent system that can securely act on a user's behalf if the user asks it to. The system investigates issues, processes documents and executes complex banking operations.

**2024.** According to the customer story, bunq becomes the first bank to launch real-time speech-to-speech AI translation. Users speak to support agents in their native language while Finn translates the conversation as it happens. The app itself is translated into 38 languages.

**Looking ahead.** bunq's team envisions users asking Finn to "set aside 20% of my income for taxes" or "move €50 from my main account to my vacation savings" and having the request carried out instantly. The story presents these requests as a vision for expanding Finn, not as features already available. In the team's words, "We're just scratching the surface of what AI can do for banking." The team added that "Anthropic's focus on trust, safety, and reasoning aligns perfectly with bunq's mission to make life easy without ever compromising security."